The Tella connector is an integration listed in the Claude marketplace for Tella, a video recording and sharing tool. It brings a user's entire Tella video library into Claude. Once the library is available there, the user can edit, polish, manage and publish Tella videos by chatting with Claude, giving instructions in plain language.